**`401` in a Claude Code gateway test**

A `401` returned to the minimal `POST /v1/messages` test of an LLM gateway for Claude Code means different things depending on where it comes from. If the gateway issued it, check the key you sent, and send it in the `x-api-key` header if your gateway reads that header. If the provider issued it, the provider credential, which the gateway uses to forward requests upstream, is wrong or expired.